**Our grading criteria already sit in an uploaded file. Can an outcome reference it, or do I paste the contents in?** *It's a long document and I'd rather not inline it every time.*

Reference it by ID. The `rubric` field of a `user.define_outcome` event in Claude Managed Agents (beta) takes either of two shapes, chosen by its `type`. The file shape points at a file through `file_id`:

```json
"rubric": { "type": "file", "file_id": "file_01..." }
```

The text shape, `{type: "text", content}`, puts the criteria right in the event:

```json
"rubric": { "type": "text", "content": "Every figure cites its source cell." }
```

For your long document, use the first one. Whichever you pick, some rubric has to be there, because the field is required on this event.